**When my MCP server rejects a request because the client lacks elicitation, can I just explain that in the message text? I thought the extra error data was always optional.**

Not for this error. The `data` field is optional on the base `Error` object, but version 2026-07-28 of the Model Context Protocol (MCP) specification makes it required on `MissingRequiredClientCapabilityError` (code -32021), the error for a request that needs a capability the client did not declare. Its `error` object must carry `data` shaped as `{ requiredCapabilities: ClientCapabilities }`. For elicitation, the response looks like this:

```json
{
  "jsonrpc": "2.0",
  "id": 1,
  "error": {
    "code": -32021,
    "message": "Server requires the elicitation capability for this request",
    "data": {
      "requiredCapabilities": {
        "elicitation": {}
      }
    }
  }
}
```

Over HTTP, that response MUST go out with status `400 Bad Request`.